**Q: I've seen a wildcard in the allowed headers for the Claude Office add-in's bootstrap preflight. That's considered safe, yes?**

Yes, for request headers. The claude-for-msft-365-install bootstrap guide recommends this CORS preflight response for `bootstrap_url`:

```
Access-Control-Allow-Origin:  https://pivot.claude.ai
Access-Control-Allow-Methods: GET
Access-Control-Allow-Headers: Authorization, X-Claude-User-Agent, *
```

The guide describes the `*` as safe because security comes from the Entra token, not from header filtering. It also keeps preflights working if the add-in adds headers in future. The origin is different: keep `Allow-Origin` pinned to `https://pivot.claude.ai`.

If your handler sits behind API Gateway or Cloud Functions, configure the `OPTIONS` preflight as well, since the browser sends one before any request with custom headers.